Keeping sensitive customer data out of an agent's sight during a co-browsing session is a matter of telling the Zoom Cobrowse SDK what to mask. In the customer support example of the Zoom plugin in anthropics/knowledge-work-plugins, fields are picked out by the selectors `.pii-mask`, `.sensitive` and `[data-private]`, and by the HTML attribute `data-private=true`, under the mask type `"custom_input"`. All of this goes into the `piiMask` object of the SDK settings:

```javascript
piiMask: {
  maskType: "custom_input",
  maskCssSelectors: ".pii-mask, .sensitive, [data-private]",
  maskHTMLAttributes: "data-private=true"
}
```